**Comparison: the Claude Platform on AWS and Claude on Amazon Bedrock**

AWS customers have two ways to build on Claude models. One is the Claude Platform on AWS, and the other is Claude on Amazon Bedrock, which stayed available after the Claude Platform on AWS became generally available on May 11, 2026. Anthropic locates the difference between them in two places: who operates the service, and which features are available.

| | Claude Platform on AWS | Claude on Amazon Bedrock |
|---|---|---|
| Role described by Anthropic | Anthropic operates the service | AWS is the data processor |
| AWS boundary | Data is processed outside it | The service operates within it |
| Fit, in Anthropic's view | Companies that want the full Claude Platform experience | Companies with strict regional data residency requirements, or that need data processed exclusively within AWS's infrastructure |

On features, Anthropic calls the Claude Platform on AWS a first-of-its-kind offering for the company, one that provides all native Claude API features from day one. Anthropic says it brought the complete Claude API feature set to AWS customers for the first time, and that every new feature and beta arrives on it the same day it goes live on the native Claude API.

The names can mislead on one point. Although "AWS" appears in the name of the Claude Platform on AWS, it is Claude on Amazon Bedrock that operates within the AWS boundary, with AWS processing the data.